The value of a tool argument can be mirrored into an HTTP header when Model Context Protocol (MCP) traffic runs over the Streamable HTTP transport. Under the 2026-07-28 schema, a server marks the argument by annotating its individual property schema within the `Tool`'s `inputSchema`, and the Streamable HTTP transport specification defines the validity and extraction rules that govern it. The annotation is optional and is named `x-mcp-header`.